The Compliance API is Anthropic's recommended way to retrieve the content of Cowork and Claude Code sessions. It returns retained per-session transcripts on request for Claude Enterprise organizations, using a Compliance Access Key. OpenTelemetry logging, the stream of per-event telemetry sent to a collector you run, is able to capture prompts and responses too, but that capability does not change the recommendation for session content.